A mixed replacement, meaning one that both adds entries to and removes entries from a Claude Tag Bundle's repositories or plugins, is refused whole for an organization with restricted changes. These are the Claude organizations that can't add repositories, plugins, credentials, or domain entries to a Bundle. The Claude Tag API (beta, Claude Enterprise organizations only) doesn't apply the removals and skip the additions; none of the request takes effect.